Version strings for published MCP servers come in several shapes, from `3.0.0-rc.2` to `2025.06.18`, and anyone building a service that collects MCP Registry listings needs a way to interpret them. The recommended first step is to attempt a semantic versioning reading wherever the string allows one. That advice is the first aggregator recommendation in the MCP Registry's versioning guidance, and it is worded as SHOULD, so it is advised rather than mandatory. The registry is still in preview and may see breaking changes or data resets before it becomes generally available.